Claude requests can be viewed in the observability platform a team already has, by sending it OpenTelemetry traces (end-to-end records of requests) from the Claude API or the Anthropic SDK. Among Anthropic's partners that take these over the OpenTelemetry Protocol (OTLP), the one billed as an intelligent observability platform is New Relic. Observability built for the age of AI refers to Dynatrace, and AI-powered observability and security refers to Datadog.